**The redirect URL for a self-registered OAuth client**

https://claude.ai/api/mcp/auth_callback is the redirect URL to register when you create an OAuth client yourself for a remote Model Context Protocol (MCP) server that Claude will use as a custom connector. Claude's setup then asks for the client ID. A client secret is entered only if the server issued one. These values belong to the option named "Your own OAuth client," which Pro and Max users and Team or Enterprise owners should pick only when the server's documentation calls for a self-registered client.